A developer whose Claude API client fails a P-384 handshake test with an error such as `wrong curve` has two fixes to choose from. One enables the `secp384r1` curve. The other, which is recommended, enables a TLS version that the Claude API is going to make mandatory in the future. That version is TLS 1.3.